Quote requests at a wholesale lighting distributor go through a sales-desk assistant that calls Claude Opus 5.5 in Microsoft Foundry. Reps wait on the phone with customers while it drafts answers, and the team had sketched a second integration outside Foundry just to try Claude's fast mode. That detour may be unnecessary. On October 15, 2026, fast mode for Claude Opus 5.5 became available on Claude in Microsoft Foundry for deployments hosted on Azure.

Two conditions decide whether the distributor qualifies. The model has to be Claude Opus 5.5, since the Foundry announcement named no other model. The deployment also has to be one hosted on Azure. The developer should confirm both for the existing Foundry deployment, and if both hold, the assistant can use fast mode where it already runs.